A logistics company wants long-running agents that reconcile shipping records and keep their state between steps. The platform engineer needs to know how long the agents' transcripts remain.

Claude Managed Agents, reached through `/v1/agents`, `/v1/sessions` and `/v1/environments`, treats sessions as stateful resources. A transcript persists until you delete it, so cleanup belongs in the engineer's design.

The service is not eligible for HIPAA readiness. It is also not eligible for zero data retention (ZDR), with one exception: self-hosted Managed Agents under Legacy ZDR. These rules extend to every Managed Agents sub-feature.

Availability can be narrower too. Under Enterprise Frontier Safeguards ZDR (EFS ZDR, in beta), or with Anthropic Human Review turned off, Anthropic's Claude Managed Agents service runs sessions only in some workspaces.